The owner of a neighborhood bakery likes the idea of setting up ads by chatting with Claude, but one worry holds her back. If she mistypes a request or changes her mind, would money start leaving her ad account straight away?

The marketplace listing for the AdWhispr Ads plugin for Claude answers this directly: "Every campaign is created paused with a preview-and-confirm step, so nothing spends until you explicitly resume it." By that account, two things stand between a request and any spending. There is a step where the user previews and confirms the campaign, and the campaign is also created in a paused state. For the baker, a campaign requested through AdWhispr Ads would sit paused after creation, and spending would begin only when she explicitly resumed it.